Suppose Claude suggests deploying from `main` in a Claude Code session, but the team deploys from `release`. To avoid making the same correction next week, have Claude store the fact in auto memory, so that later sessions begin with it already known. The way to do this is to open the correction with "remember that…", as in "remember that we deploy from the release branch, not main."